**Mechanistic L4 drafts in OpenShell**

A mechanistic draft is a broad L4 policy proposal that an NVIDIA OpenShell sandbox writes automatically when it observes a denial it cannot scope to L7, the application layer. It gives the operator something concrete to look at. The OpenShell v0.1.2 policy advisor guide says an agent can replace one by submitting a refined L7 proposal for the same `(host, port, binary)`. The gateway then rejects the draft on its own with reason "superseded by chunk X". The new submission wins by structural overlap, with no extra cleanup or `supersedes_chunk_id` needed.